Two different `type` keys appear when a Ruby message refers to an uploaded file, and they answer different questions. The outer one describes the kind of content, so a PDF gets `"document"` and a photo gets `"image"`. The inner one, inside `source`, is `"file"`, which marks a Claude Files API reference and sits beside `file_id`. Below, `pdf` and `photo` are results of `client.files.upload` in Anthropic Ruby SDK 1.64.0 or later.

```ruby
content = [
  { type: "document", source: { type: "file", file_id: pdf.id } },
  { type: "image", source: { type: "file", file_id: photo.id } },
  { type: "text", text: "Does the photo match the description?" }
]
```